Which tool fits when Claude needs to keep scratchpad notes, change a file or operate a desktop? Scratchpad memory is covered by `memory`, file edits by `text_editor` and desktop control by `computer`. Controlling a browser calls for `browser`, and shell commands call for `bash`. In every one of these cases the developer's application does the actual work, using a schema published by Anthropic. The Claude API groups these five as Anthropic-schema tools.